Planning to patch a config file inside a running container, a wedding-venue marketplace's developer wants different logging and an extra allowed address range for the component that forwards Claude's calls to the booking server.

No patching is needed. With the Anthropic Helm chart for MCP tunnels on Claude Platform (research preview), fields placed under `gateway.config` in `values.yaml` are passed through to the proxy's configuration file. The ones most often adjusted are:

- `log_level`
- `upstream.allowed_ips`, relevant when a managed Kubernetes distribution puts the Service CIDR outside the standard private ranges and routes target in-cluster Services
- `upstream.tls`

Their full paths start with the prefix, as in `gateway.config.upstream.allowed_ips`.

Three fields are exceptions. The chart always supplies `listen_addr`, `tls.cert_file` and `tls.key_file` itself, so values written for them under `gateway.config` are ignored.